A repository's `sandbox.filesystem.allowRead` entries, which re-open paths for reading by sandboxed commands, can be excluded by Claude Code because of other settings. One case is managed settings or the `--settings` flag including certain keys or a read deny, such as a `denyRead` entry. Another is an `ask` entry in your user settings that blocks reads. In that second case Claude Code excludes some of the entries, for example those at or inside the blocked path.